The `ref` parameter of the custom browser tool in Anthropic's `browser-use-demo` quickstart identifies a page element by reference, so Claude can target the element itself. The demo's README, in the `claude-quickstarts` repository, lists reliability as an advantage of this approach over coordinate-based automation. Its reasoning is that element-based targeting works across different screen sizes and layouts, while pixel coordinates break when windows resize.